The constructor is not the only place where the Anthropic Python SDK takes a custom HTTP client. When the customization should be chosen request by request, such as a proxy for one particular Claude API call, the method to use is `with_options()`. Give it an `http_client` value made with `DefaultHttpxClient`, the class that keeps SDK defaults like timeouts and connection limits in place.

```python
client.with_options(
    http_client=DefaultHttpxClient(
        proxy="http://my.test.proxy.example.com",
    ),
)
```

`DefaultHttpxClient` is imported with `from anthropic import DefaultHttpxClient`.